**Can a thread tell me which agent and model it uses?**

*I've got a Managed Agents thread ID and I'm curious what agent sits behind it. Does fetching the thread only give an agent ID, or more?*

It gives more. In the example response for the Claude API's beta Get Session Thread endpoint, `agent` is a full object. It has an `id` beginning with `agent_`, plus `name`, `description`, `system` (the system prompt text), `execution_identity`, `mcp_servers`, `skills`, `tools`, `type` and `version`. The `model` field is itself an object:

```json
"model": {
  "id": "claude-opus-5-5",
  "effort": { "type": "low" },
  "inference_geo": "inference_geo",
  "speed": "standard"
}
```

The sample agent is named `Researcher`, is described as "A focused research subagent.", and is at `version` 1 with empty `mcp_servers` and `skills` arrays.